**Q: Good problem to have: after several rounds of tuning our Claude app, one variant wins almost every comparison against our saved baseline outputs. Now the number barely tells variants apart. Should we swap in the winner as the new baseline?**

Add it, but don't swap. In a pairwise eval, a judge model compares fresh outputs with a frozen reference, a set of baseline outputs saved to disk once. When a variant saturates near 100% win rate against that reference and the metric stops discriminating, freeze that variant's outputs as a second reference.

The original reference stays in place. Carry both win-rate columns forward, one against the original baseline and one against the newly frozen variant.